The Azure SQL Developer plugin, made by Microsoft and listed in the Claude plugin marketplace, directs an agent toward a specific image. Its listing says the agent works "using the real Private Preview image instead of the SQL Server image." The Private Preview image is that of Azure SQL Developer, the Azure SQL Database engine running locally in a container.